The browser use tool on Claude Platform is built for tasks that take place entirely inside webpages, such as filling forms, reading page content or working across tabs. For that kind of work it is a closer fit than the computer use tool, which operates a full desktop. The developer's application drives a browser under its own control and returns screenshots or page state to Claude.